The accessibility-review skill, part of the Design plugin in Anthropic's knowledge-work-plugins repository, can carry its WCAG 2.1 AA audit results into a project tracker. If a project tracker connector (the placeholder `~~project tracker`) is connected, the skill tells Claude to create a ticket for each accessibility finding, including its severity and WCAG criterion, and to link findings to existing accessibility remediation epics.